A theatre's costume-inventory app draws a timeline of each cataloguing job. For jobs whose session a stage manager archived midway, the last bar has no right edge, because the live feed went silent.

The jobs are dynamic workflow runs in Claude Managed Agents (beta), and each bar is a phase, a stage the workflow declares. The API guarantees that every phase that starts also ends. If a phase is still open when the run ends, its `workflow_run.phase_ended` comes before the run's `workflow_run.status_ended`, so in ordinary cases the app never has to invent a closing edge.

Archiving changes only where the events are found. After the session is archived, neither of those two events arrives on the stream. The app gets them by listing the session's events, then closes the bar by matching `phase_started_id` to the phase's start.